Fatima, a recruiter whose agency is on a Claude Team plan, wants Claude to update her Google candidate tracker straight from a chat. She asks a colleague what has to be switched on and who is able to do it.

Editing Google files from Claude requires turning on the Google Docs, Sheets, and Slides connectors, which Anthropic released in beta on October 6, 2026. These connectors are what Claude uses to create and edit Google files from the conversation. On Team and Enterprise plans there is an earlier step: an owner or primary owner needs to enable the connectors first. The order for Fatima is to ask an owner or primary owner of the agency's plan to enable them, turn them on herself, and then paste the tracker's link into the chat.